**Q: Opened my MCP tunnel's detail page on Claude Platform. I see Connection and Certificates sections. Where do I go to archive it?**

Step back to the list. **Archive** is an item in the row menu of each tunnel on the Claude Console's MCP tunnels page, `platform.claude.com/workspaces/default/resources/mcp-tunnels`. Pick the workspace that holds the tunnel in the sidebar, find the tunnel's row, open its menu, and select **Archive**. You need the admin role in your organization.

Check that you have the right row before you click. The tunnel, which carries traffic to MCP servers in your private network, stops accepting connections immediately, and the action can't be reversed. MCP tunnels on Claude Platform are a research preview feature.